Scheduled tasks in Claude each carry their own approval mode. For a scheduled task that uses the Google Drive connector, select **Manual** if you want to approve each change, such as creating a file or sharing one that Claude created. Because the mode belongs to the individual task, make this selection on every task that uses Google Drive.